Two code paths exist in a ferry-timetable assistant's backend: bad news about the storage bucket opens an incident, and good news closes it. The maintainer would prefer one path that trusts neither message blindly.

That matches how customer-owned storage events work in organization webhooks, a beta feature on the Claude API. For `external_storage.failed` and `external_storage.recovered` alike, the handler returns `2xx` first. It then fetches the bucket named in `data.id` with an Admin API key or an `org:admin` token:

```http
GET /v1/organizations/external_storage/{external_storage_id}
anthropic-beta: efs-2026-10-01
```

The branch comes afterward and depends on `status.healthy`, whichever event type arrived. Read that field with care, because the request doesn't test the bucket live. It reports whether the bucket passed the latest check that reached a result, and `status.last_checked_at` gives the time of that check.